**Registry entries, Server Cards and `_meta`**

An MCP Registry entry can either reference or embed the remote information from an MCP Server Card, the static document that describes a remote Model Context Protocol (MCP) server. This arrangement comes from SEP-2127, a Final Extensions Track proposal created 2026-01-21. Because the Server Card extension defines no package-installation types, a vendor that needs to attach installation hints directly to a card can put them in the card's optional namespaced `_meta` data.